The Wix plugin for Claude provides 16 specialized skills. Together they cover the full development workflow of the Wix CLI, the Wix command-line interface. The areas named in its Claude marketplace listing are dashboard extensions, backend APIs, site widgets, service plugins and CMS (content management system) data collections. The listing presents these five areas as the range that the skills span.